**I take it I can have Claude delete old Postman workspaces with the connector, the same way it deletes collections?**

The Postman connector's listing in the Claude marketplace doesn't name a tool for that. For Postman workspaces it shows only two tools, createWorkspace and updateWorkspace. Collections have deleteCollection and environments have deleteEnvironment, but the listed workspace tools include no delete tool and no get tool. Going by what the listing names, workspace support in the Postman connector for Claude consists of creating a workspace and updating one.